**Fewer choices for interns, an extra server for analysts**

Two requests land on a consultancy administrator's desk. The intern coordinator wants interns to see a shorter list of models in Claude Desktop 3P. The analytics lead wants an MCP server that isn't configured for the organization yet, added just for her group.

In the Enterprise Admin Console, a permission policy sets different values for one group. The first request fits directly, since a policy can narrow the organization-wide model list. The second can't be met in a policy alone. For managed MCP servers, as for the model list, a policy can narrow the organization-wide list but can't add to it. The new server has to be in the organization-wide list on the **Connectors** page.

Models have one further rule: a policy with its own connection, set by editing **Inference provider** in the policy, has its own model list.